`go_near` is the call that Agent Battle's `mining` skill recommends for getting a Minecraft bot deep underground quickly. In this Anthropic workshop demo on Claude Managed Agents, the skill has the agent pass its current x and z along with a deep y:

```
{"pos": {"x": <x>, "y": -55, "z": <z>}}
```

The pathfinder then digs straight down in one action, according to the skill. It warns against descending by calling `mine_block` on stone again and again, which wastes turns and pickaxe durability.